At a payroll-software firm, marketing reports handing over 200 good leads, while the sales team complains that it accepted only 50. The operations manager wants one figure that both teams can discuss.

The `performance-report` skill in the marketing plugin of Anthropic's knowledge-work-plugins repository defines the two stages. Marketing qualified leads (MQLs) are leads meeting marketing qualification criteria, and they show top-of-funnel effectiveness. Sales qualified leads (SQLs) are MQLs accepted by sales, and they show lead quality.

The figure that links them is the MQL to SQL conversion rate, calculated as SQLs / MQLs. According to the skill, it shows marketing-sales alignment and lead quality. For this firm it is 50 / 200, or 25%. The skill gives no benchmark range for pipeline metrics, so it does not label that result good or bad.